Getting an NVIDIA OpenShell gateway to respond again depends on whether the CLI has one registered, and `openshell status` tells the two cases apart. When none is registered (`No gateway configured.`), run `openshell gateway add https://127.0.0.1:17670 --local --name openshell`. When one is registered and silent, restart it with `systemctl --user restart openshell-gateway`, or `brew services restart openshell` on macOS, and then read the gateway log. The claude-quickstarts runbook gives these steps for the case where `openshell sandbox list` fails, which the `start.sh` script of its `openshell/` sandbox demo reports as `no OpenShell gateway answered`.